# Questions and Answers on the Ralph Loop Plugin's Origins and Philosophy

**What is the Ralph Loop plugin, and where is it?**
It is an implementation of the Ralph Wiggum technique for iterative, self-referential AI development loops in Claude Code. The code lives in the `plugins/ralph-loop` folder of `claude-plugins-official`, a GitHub repository of Anthropic's.

**Where does the name come from?**
The Ralph Wiggum coding technique that inspired it is named after the character from The Simpsons. It embodies persistent iteration despite setbacks.

**What is the method in its simplest form?**
In Geoffrey Huntley's words, "Ralph is a Bash loop". A `while true` repeatedly feeds a prompt file to an AI agent, which improves its work iteratively until completion.

**Which principles does the plugin's README state?**
There are four.

1. Iteration ranks above perfection, so the first try need not be perfect and the loop refines the work.
2. Failures are data. "Deterministically bad" means that failures are predictable and informative, and they can be used to tune prompts.
3. Operator skill matters, because success depends on good prompts and not just on a good model.
4. Persistence wins, and the loop handles retry logic automatically.

**What results are claimed?**
The README reports that the approach generated 6 repositories overnight in Y Combinator hackathon testing. It also reports one $50k contract completed for $297 in API costs, and a whole programming language called "cursed" created over 3 months.